`prev_page` is the response field that holds the cursor for the previous page in Claude Managed Agents (beta). It appears only on endpoints that support backward pagination, and currently `GET /v1/sessions` is the sole one. On the first page of the sessions list, `prev_page` is `null`. Other list endpoints do not return it as `null`; they leave the field out of the response entirely.